Opening a new PagerDuty incident through the API means pointing at other objects by `id` and `type`. The service, priority, escalation policy and each assignee are written as follows, in shorthand where the caller supplies each `id` value:

```
"service":{"id","type":"service_reference"}
"priority":{"id","type":"priority_reference"}
"escalation_policy":{"id","type":"escalation_policy_reference"}
"assignments":[{"assignee":{"id","type":"user_reference"}}]
```

These sit in an `incident` object alongside `"type":"incident"`, `title`, `urgency`, `incident_key` and `"body":{"type":"incident_body","details"}`. The pagerduty-api skill in Anthropic's claude-tag-plugins repository says to send that object, with the required `From:` header, to `POST /incidents`.